Kwame keeps a spreadsheet of his department's cloud-run Claude sessions, refreshed weekly. A colleague deleted one last Tuesday, and Kwame has been searching the latest export for a row marked as deleted so that he can update his totals.

No such row will appear. The Compliance API does not return deleted remote sessions, which are Cowork sessions that run in Anthropic-managed cloud environments. That holds for both endpoints: List remote sessions (`GET /v1/compliance/apps/sessions/remote`), which gives session metadata, and the messages endpoint, which gives transcripts. The `status` values are `active`, `paused`, `archived`, `failed` and the transient `pending`, and none of them marks a deletion. An `archived` session is a different thing from a deleted one.

To spot the change, Kwame compares the `id` values he stored earlier with those in a fresh, fully paged listing. Asking the messages endpoint for the deleted session's transcript will not bring it back either.